The load balancer or ingress in front of the `cma-server` Service for self-hosted Claude Managed Agents on Kubernetes needs specific size and timeout settings. It must accept request bodies up to 32 MiB, with higher limits for uploads if you use the Files API. Its default read timeout must be 2 minutes. Git requests need a read timeout of 10 minutes, applied to paths that match this pattern:

```
^/cma-[a-z]+/git/
```